# Decision guide: your next move after a reply from Claude

Once Claude has responded, the useful next step depends on what you see in the reply.

**The draft is close but needs edits: give specific feedback.** A brief instruction like "Make it shorter" is acceptable. An instruction that names the changes, like "Cut the first two paragraphs and make the conclusion more action-oriented," gets better results.

**The substance is right but the layout is wrong: show the format.** In this case Claude has grasped what you are asking for but not how it should be presented. Paste an example of the layout, or spell out the structure: "Use bullet points with bold headers for each section."

**The reply states facts you plan to rely on: verify.** A confident tone does not establish accuracy. Claude occasionally generates information that is plausible but incorrect, particularly for specific facts and niche topics. When the work is high-stakes, three measures help:

- Check the key facts independently.
- Ask Claude to cite its sources or to indicate how confident it is.
- Enable web search so that responses are grounded in current information.

**The conversation has gone off track: consider starting fresh.** Redirecting is one option, but it is sometimes quicker to open a new chat and begin with a clearer prompt. If format was part of the trouble, put the example or the explicit structure into that new opening prompt.